An architecture firm connected its drawing-catalog MCP server to Claude Enterprise during the MCP tunnels research preview. The tunnel's page carried the banner "This is a beta tunnel." After a compromise, the engineer wants to copy the old configuration, edit a few lines, and install the replacement.

A tunnel with that banner doesn't get its files reused. The reason depends on how the stack is deployed:

* **Helm:** Start from a new `values.yaml`. Chart 3 refuses the values and images of chart 2, the research preview's chart.
* **Docker Compose:** Use a new directory. The old `.env` can hold the old token or key.

With fresh files in place, follow the Helm or Docker Compose setup with new tokens and a new certificate authority (CA), and add the connectors again.